Nothing in a chess-coaching app's requests says how hard the model should think. The developer never needed to say, and plans to swap Claude Sonnet 5.5 for Claude Sonnet 5.6 while leaving the rest alone.

That swap changes a setting silently. Effort is the only request parameter that controls how much Claude Sonnet 5.6 thinks, and its default is `medium`. On Claude Sonnet 5.5 and Claude Sonnet 5 the default was `high`, so a Messages API request that names no effort drops from `high` to `medium` after the move.

To keep requesting `high`, the developer states it in `output_config`, shown here with the Python SDK:

```python
response = client.messages.create(
    model="claude-sonnet-5-6",
    max_tokens=4096,
    messages=[{"role": "user", "content": "Why did my queen sacrifice fail?"}],
    output_config={"effort": "high"},
)
```